**Hi! I got chat working in my Android app with Zoom Contact Center, and now I'm adding video. Do I just copy what I did for chat, or is opening a video session different somehow?**

It is a little different. For video, the Contact Center Android SDK lifecycle guide in the partner-built Zoom plugin (in Anthropic's knowledge-work-plugins repository) has you configure the preview and auto-join options as needed, and then call `fetchUI()`. Chat uses an explicit `login()` before `fetchUI()`, whereas the guide says that "login is typically internal for video flow." Note the word "typically": the guide describes internal login as the usual case and does not promise it for every case. The video launch it lists is the optional configuration followed by `fetchUI()`.